**`BetaManagedAgentsSpanOutcomeEvaluationOngoingEvent`**

`BetaManagedAgentsSpanOutcomeEvaluationOngoingEvent` is a periodic heartbeat in the session events of Claude Managed Agents on Amazon Bedrock (beta). It is emitted while an outcome evaluation cycle is in progress, a cycle in which a grader reaches a verdict on whether criteria are met. The cycle begins with `span.outcome_evaluation_start` and completes with `span.outcome_evaluation_end`. Between those two events, the heartbeat distinguishes an evaluation that is actively running from one that is stuck.